Before turning on one particular Claude API feature, a developer checks that the chosen model is among the supported ones, finds the beta headers that apply, and looks at a trigger config that governs the feature's triggering. Those three checks describe the setup of compaction, which is restricted to the models that support it.